The top of your difficulty range is where a first assignment for Claude Fable 5 should come from. In practice, that means a task harder than anything you would have assigned to prior models. Testing Claude Fable 5 only on simpler workloads tends to undersell its capability range, although it also performs reliably on more straightforward tasks. The teams that see the best outcomes point it at their hardest unsolved problems.